**`count_tokens` started rejecting my request right after I added the tool search tool. Did I break something?**

No. The Claude API's `count_tokens` method rejects server tools, and the tool search tool is one of them. To measure input size for such a request, send a real message limited to one output token and read the billed input from its usage. In Anthropic's Python SDK:

```python
import anthropic

client = anthropic.Anthropic()

# MODEL, SYSTEM_LEAN and other_tools are your own values
tool_search = {"type": "tool_search_tool_regex_20251119", "name": "tool_search_tool_regex"}

usage = client.messages.create(
    model=MODEL,
    max_tokens=1,
    system=SYSTEM_LEAN,
    tools=[tool_search] + other_tools,
    messages=[{"role": "user", "content": "Claim CLM-001: rear bumper damage"}],
).usage
print(usage.input_tokens)
```

You can compare `usage.input_tokens` with the counts you took earlier through `count_tokens`.